**The six steps of a RAG pipeline**

A complete retrieval-augmented generation (RAG) pipeline, as laid out in the Claude Academy course on Claude with Google Cloud's Vertex AI, runs through six steps:

1. Chunk the document text into manageable pieces.
2. Generate embeddings, which are numerical representations of each chunk.
3. Store the embeddings in a vector database.
4. Embed the user's query with the same embedding model.
5. Find the stored embedding most similar to the query embedding.
6. Build the final prompt, which gives Claude the question and the most relevant chunk.